**Requirements for a skill `url` in Claude for M365**

The `url` field of an entry in a bootstrap `skills` array tells Claude for M365 (the Claude Office add-ins on third-party platform deployments) where to download an admin-provisioned skill file. It must use HTTPS, must not redirect, and must allow CORS for `https://pivot.claude.ai`. Each download gets 15 seconds, and time spent waiting for a connection is included. The add-in fetches up to 20 files at a time. Serve a long list of files over HTTP/2: over HTTP/1.1 a browser opens about six connections to a host, and queued downloads use up their 15 seconds while waiting.